Planning two integrations, a developer has one tool that runs on his own laptop and another hosted on a remote machine, and he wants to know how an AI assistant will talk to each. The Model Context Protocol (MCP), the open standard for how LLMs communicate with external systems, uses different transports, meaning the ways messages travel between an assistant and an MCP server. Anthropic's October 31, 2025 article says Stdio transport for local servers provides minimal overhead. For remote servers, Server-sent events (SSE) and Streamable HTTP maintain persistent connections. The laptop tool would therefore be a local MCP server using Stdio, while the hosted one would be a remote MCP server using SSE or Streamable HTTP.